**Eight kinds of item with a `find_` tool**

Data views, dimensions, metrics, segments, calculated metrics, audiences, date ranges and projects are the eight kinds of item that have a tool named for finding them. The matching names are all plural: `find_DataViews`, `find_Dimensions`, `find_Metrics`, `find_Segments`, `find_CalculatedMetrics`, `find_Audiences`, `find_DateRanges` and `find_Projects`. These eight tools come with the Adobe Customer Journey Analytics plugin listed in the Claude marketplace.